One beta name per array element, inside the request body, is the format that Amazon Bedrock's InvokeModel API expects when a Claude beta is enabled. A header is not consulted there. The array is called `anthropic_beta`:

```json
{
  "anthropic_beta": [
    "thinking-binding-controls-2026-08-01",
    "mid-conversation-tool-changes-2026-07-01"
  ]
}
```

This snippet shows only that part of the body, and acceptance of a given beta depends on the platform. Requests to Bedrock's `bedrock-mantle` endpoints use the hyphenated `anthropic-beta` header for the same purpose.